Ray is a technical writer who enlarges his Mac's display with macOS Zoom. In Claude Code, the magnified area doesn't follow where he types, so he keeps dragging the view over to find his place.

Claude Code marks the typing position with an inverted-text cursor indicator. Setting the environment variable `CLAUDE_CODE_ACCESSIBILITY` to `1` disables that indicator and keeps the native terminal cursor visible, which lets screen magnifiers like macOS Zoom track the cursor position.

```bash
export CLAUDE_CODE_ACCESSIBILITY=1
claude
```

Typed this way, the variable lasts for the current terminal session only. Ray adds the `export` line to `~/.zshrc` so that every session gets it. The assignment prints nothing on success, and `echo $CLAUDE_CODE_ACCESSIBILITY` in the same shell confirms the value.